**Claude Desktop 6.6395.0 and recovering left-out files**

Claude Desktop 6.6395.0 or later is needed on both devices before recovering the attached or output files that an earlier export left out of chats or tasks in Claude Desktop on third-party (3P). After updating both, the user exports again on the old device and selects a date range that covers the sessions that are missing files. If the export's last screen lists items that the user needs, the user stops at that point and resolves the export problem first.